**Building a back-and-forth chat in one process with the Claude Agent SDK**

When one running process holds a conversation with an agent over several turns, passing session IDs around by hand is unnecessary. Both language versions of the Claude Agent SDK offer an interface that keeps track of the session, meaning the conversation history, from one call to the next. TypeScript developers set `continue: true` on later `query()` calls. Python developers send every prompt through one `ClaudeSDKClient`:

```python
async with ClaudeSDKClient(options=options) as client:
    await client.query("Analyze the auth module")
    async for message in client.receive_response():
        print(message)

    await client.query("Now refactor it to use JWT")
    async for message in client.receive_response():
        print(message)
```